**A custom `steward` command alongside `.claude/skills/steward/SKILL.md`**

A custom Claude Code command named `steward` needs one extra check when the repository also contains `.claude/skills/steward/SKILL.md`. Once you've turned off the built-in `/steward` and restarted Claude Code, check which of the two runs. Leave the repository's file as it is, since PR Steward and the watch (Claude's ongoing work on a pull request) read it as instructions.